A user-level profile on macOS is a Claude Desktop configuration profile installed for one user account. An administrator who deployed one for Claude for Government should copy all of its keys into the computer-level profile, also called the machine profile, which applies to the whole Mac. Timing matters on a Mac that has both profiles: the copying must be done before the app updates, because newer versions of Claude Desktop ignore the user-level profile.